Before listing an organization's federation rules with the Claude API, you need an OAuth access token scoped to `org:admin`, since Admin API keys are refused. Such a token can come from a workload identity federation rule, often abbreviated WIF. It can also come from running `ant auth login --scope org:admin`. Either route supplies the credential for `GET /v1/organizations/federation_rules`, the List Federation Rules call.